At a furniture-assembly help service, certain calls must leave the app without the Claude API key, because a relay supplies the credential later. The lines that used to strip it still run without complaint, yet the key now reaches the relay.

The SDKs for API version `2026-10-21` put the key in `Authorization`, so removing `X-Api-Key` misses it. Change the target:

| SDK | No longer keeps the key off | Use |
|---|---|---|
| Python | `extra_headers={"X-Api-Key": omit}` | `extra_headers={"Authorization": omit}` |
| Go | `option.WithHeaderDel("X-Api-Key")` | `option.WithHeaderDel("Authorization")` |
| PHP | `'extraHeaders' => ['X-Api-Key' => null]` | `Authorization` set to `null` |
| Ruby | `extra_headers: {"x-api-key" => nil}` | `"authorization"` set to `nil` |

A whole PHP client should have `Authorization` removed in a middleware. Skip this swap where the request should still carry an authentication token, since removing `Authorization` drops the token.